**A mid-turn session on a retiring Claude Code runner**

If a session is partway through a turn when its self-hosted runner hits the time set by `--retire-at`, the runner holds the release until that turn is over. Before v2.1.280 it released the session the moment the turn finished. From that version on, it first gives the session's process time to report the turn's end to Anthropic. The upper limit on that wait is `SELF_HOSTED_RUNNER_POST_TURN_SETTLE_MS`. This applies to Claude Code self-hosted environments, a public beta for Team and Enterprise organizations.